An IT strategist at a pharmaceutical company has one AI project working in a single department and must decide how to think about spreading it further. AbbVie described a similar path in a testimonial on Anthropic's Claude for Life Science Teams page. It said Claude powers its Intelligent Medical Insights, which it uses to better serve healthcare professionals, and that Claude anchors "the agentic AI ecosystem behind a rapidly growing set of use cases." For the wider rollout, AbbVie named Claude Enterprise. It said it is "now exploring ways to scale that foundation across all of AbbVie" to accelerate its mission of delivering innovative medicines to patients worldwide. The strategist should read the company-wide expansion as something AbbVie was exploring, while the existing uses were already in place.